Claude's default aesthetic for the files it designs in the Claude app, such as Excel dashboards and PowerPoint decks, is professional but conservative. When visual impact matters, the prompt should give specific direction on color palette, typography and hierarchy, for example "Use premium typography with strong hierarchy—this should look expensive." Including a phrase like "consulting-grade quality" or "portfolio-worthy execution" activates higher design standards.